To carry a resource's contents as text in the Model Context Protocol (MCP), schema version 2026-07-28, an object needs two things: the resource's address in `uri` and the text itself in a `text` string. A known MIME type can go in `mimeType`, and `_meta` can be attached, though neither is mandatory. Unlike `TextContent`, which is tagged with `type: "text"`, this object has no `type` property at all. Its name in the schema is `TextResourceContents`.

```json
{
  "uri": "file:///example.txt",
  "mimeType": "text/plain",
  "text": "Resource content"
}
```